**Why did Claude in Chrome stop working in Claude Code right after IT rolled out their MCP file? I never even saw an error.**

That matches the default behavior. When an administrator deploys `managed-mcp.json`, the file that gives an organization exclusive control over MCP servers, Claude Code blocks its built-in Claude in Chrome server in terminal sessions. The prompt to install the browser extension no longer appears. If you had turned on Chrome by default, your sessions start without it and print no warning, which explains the silence.

You can surface the cause yourself. If you would otherwise be able to use Claude in Chrome, run:

```
claude --chrome
```

Claude Code exits at startup with an error naming `allowClaudeInChromeWithManagedMcp`, the setting your administrator controls.